The `xlsx` Skill prompt in the reporting pipeline of the Claude Cookbook notebook "Claude Skills for financial applications" (October 15, 2025) describes the Excel workbook one sheet at a time. Sheet 1, "Quarterly KPIs", asks for quarter-over-quarter growth calculations, average and total rows, conditional formatting for trends, a line chart of the revenue trend and a column chart of customer count. Sheet 2 is specified like this:

```text
Sheet 2 - "YoY Comparison":
Compare Q4 2024 vs Q4 2023 for all metrics.
Calculate percentage changes and highlight improvements.
```